Deji tests desktop software for a fitness studio's online classes. His checklist for the Mac app covers launching, signing in and entering a class, but he is unsure what belongs at the bottom of it once the class is over. The app uses the Zoom Meeting SDK, and the Zoom plugin for Claude describes the end of its life in a reference called macOS Lifecycle Workflow.

Two steps close the six-step sequence. Step 5 is leave/end handling, which follows the step where meeting controllers are registered and in-meeting features are activated. Step 6, the final one, is SDK cleanup and process teardown. The reference lists them as separate steps, so Deji adds two groups of checks in that order: first how the app handles leaving or ending a meeting, and then whether the SDK is cleaned up and the process torn down.